# How to ask Claude a question about a local image with the Anthropic Python SDK

These steps follow the Claude Cookbook notebook on vision best practices, published May 8, 2024.

**1. Install and set up.** Run `%pip install anthropic IPython` in a notebook cell, then import the three dependencies, create a client and choose a model. `Image` from `IPython.display` previews pictures in the notebook.

```python
import base64
from anthropic import Anthropic
from IPython.display import Image

client = Anthropic()
MODEL_NAME = "claude-opus-5-5"
```

**2. Encode the file.** Base64 represents binary data as text. Open the file with `"rb"` (binary mode), encode its bytes, and decode the result into a string.

```python
def get_base64_encoded_image(image_path):
    with open(image_path, "rb") as image_file:
        binary_data = image_file.read()
        base_64_encoded_data = base64.b64encode(binary_data)
        base64_string = base_64_encoded_data.decode("utf-8")
        return base64_string
```

**3. Build the message and send it.** A user message's `content` is a list of content blocks, each labeled with a `type`. Put the image block first and the question after it in a text block. Set `media_type` to `image/jpeg` for a .jpg file or `image/png` for a .png file.

```python
message_list = [
    {
        "role": "user",
        "content": [
            {
                "type": "image",
                "source": {
                    "type": "base64",
                    "media_type": "image/jpeg",
                    "data": get_base64_encoded_image("../images/best_practices/nine_dogs.jpg"),
                },
            },
            {"type": "text", "text": "How many dogs are in this picture?"},
        ],
    }
]
response = client.messages.create(model=MODEL_NAME, max_tokens=2048, messages=message_list)
```

**4. Read the answer.** The response is also a list of blocks, and it may lead with a thinking block. Select blocks whose type is `text` instead of assuming that the answer sits in the first position.

```python
def get_response_text(response):
    return "".join(block.text for block in response.content if block.type == "text")

print(get_response_text(response))
```